**How a shift-click reaches your desktop driver**

A click with a held modifier arrives as a `left_click` call whose `text` field is a key name like `"shift"`. That field is a modifier here, not text to type. The target comes in `coordinate` as `[x, y]`, and when the value is null or undefined in TypeScript (`None` in Python), the driver should click at the cursor's present position. This applies to the beta computer toolset in the Anthropic TypeScript and Python SDKs, where you implement the method on a `BetaAbstractComputerToolset20260801` subclass.

```typescript
protected override async left_click(
  ctx: BetaToolsetCallContext,
  input: BetaComputerLeftClickInput
): Promise<void> {
  await this.display.click(input.coordinate, input.text); // your own wrapper
}
```